**Q: What does Task 3 of the initiating-coverage skill do?**

A: Task 3 is Valuation Analysis. The initiating-coverage skill belongs to the equity-research vertical plugin in Anthropic's GitHub repository anthropics/financial-services, and its third task performs a comprehensive valuation by three approaches: DCF (discounted cash flow), comparable companies and precedent transactions. The step-by-step instructions for carrying it out are in the skill's file `references/task3-valuation.md`, whose full path in the repository is `plugins/vertical-plugins/equity-research/skills/initiating-coverage/references/task3-valuation.md`. The task requires the financial model from Task 2 (Financial Modeling) and must not be started until that model is complete.